**What a Claude video creation agent needs to do**

A video creation agent built with Claude has three jobs. It generates video content using tools like FFmpeg, it verifies that audio dialogue is placed correctly, and it checks that visual elements appear as expected. The second and third jobs are forms of environment inspection, in which Claude observes the results of its actions. Generating the video is therefore only one part of the agent's task.